For a conference talk about building a tabletop-game narrator, a developer wants one slide on how the underlying model was checked for safety before release. The narrator runs on Claude Opus 4.8, and so far the slide holds only his own impressions from playtesting.

The document to cite is the Claude Opus 4.8 system card. It records two things: the safety evaluations of the model, and the decisions made about deploying it. He can read it at https://www.anthropic.com/claude-opus-4-8-system-card. The host is anthropic.com, whereas pages such as Pricing and Model deprecations live on platform.claude.com.

This card concerns Claude Opus 4.8 specifically, a legacy model released on May 28, 2026 that is still available. His slide should therefore name that version next to anything it takes from the card, especially if the narrator later migrates to Claude Opus 5.6, the current Opus model.